A risk officer wants the optimistic, expected and pessimistic outcomes for a company side by side, plus the supporting schedules behind them. In Anthropic's anthropics/financial-services repository, the equity-research plugin's initiating-coverage skill covers this in Task 5 (Report Assembly). Claude is instructed to read Task 2's `Scenarios` tab in the financial model workbook and extract the full Scenario Comparison table. Metrics such as Revenue, EBITDA and margins form the rows, and Bull, Base and Bear form the columns. Task 5 also lists seven other supporting tables to extract: the cash flow statement, balance sheet highlights, a key metrics dashboard, a margin bridge, a working capital schedule, a TAM (total addressable market) sizing table and a market share table. These count toward the report's 12-20 tables.